**`monitors/monitors.json` and `experimental.monitors`**

`monitors/monitors.json` is the file where a Claude Code plugin lists its monitors, the background shell commands whose output reaches Claude as notifications. It holds a JSON array:

```json
[
  {
    "name": "error-log",
    "command": "tail -F ./logs/error.log",
    "description": "Application error log"
  }
]
```

The `experimental.monitors` key in the plugin manifest accepts the same array inline or a path to a JSON file. When that key is set, Claude Code reads it instead of `monitors/monitors.json`.